`traces` is a nested object inside the `openTelemetry` client option of the Anthropic TypeScript SDK, and it is where `contentMode` is written. Its sibling `tracerProvider`, which takes the OpenTelemetry tracer provider, sits directly under `openTelemetry`. The full paths are therefore `openTelemetry.tracerProvider` and `openTelemetry.traces.contentMode`.

```typescript
const client = new Anthropic({
  openTelemetry: {
    tracerProvider: provider,
    traces: { contentMode: "content" },
  },
});
```